A researcher at a biotech lab hit her spending cap and asked for more. Her administrator, Wen, already has the request's ID in a terminal variable and wants to say yes from the command line.

The Claude API's Approve Spend Limit Increase Request endpoint does this in one call:

```bash
curl https://api.anthropic.com/v1/organizations/spend_limit_increase_requests/$SPEND_LIMIT_INCREASE_REQUEST_ID/approve \
    -H 'Content-Type: application/json' \
    -H 'anthropic-version: 2026-10-21' \
    -H "Authorization: Bearer $ANTHROPIC_API_KEY" \
    -d '{
          "amount": "50000",
          "period": "monthly"
        }'
```

The request must be pending. The call is a POST that writes a per-user spend limit at `amount` for the requester and changes the request's status to `approved`. Here `"50000"` is in minor units, which is $500.00 for an organization billed in USD. If Wen omitted `period`, it would default to the period the member was blocked on. Anthropic emails the researcher unless `suppress_notification` is set.